**Q: We organize a lot of our work in Affinity lists. I assumed the Claude plugin has a single tool for lists and that's it. Correct?**

That assumption is mistaken. The Affinity plugin for Claude has a whole group of list tools:

- `get_lists`
- `get_list_info`
- `get_list_fields`
- `get_list_field_dropdown_options`
- `get_list_entries`
- `get_single_list_entry`
- `create_list_entry`

Six of these seven carry the `get_` prefix, and `create_list_entry` is one of the plugin's three create tools. Two further tools named on the Affinity listing in the Claude marketplace also refer to list entries: `get_company_list_entries` and `get_person_list_entries`.